**How do I make my OAuth authorization server reachable through a Claude Platform MCP tunnel, next to the MCP server?**

Give it its own entry in the proxy's `routes` map:

```yaml
routes:
  mcp: http://your-mcp-server:8080
  auth: http://your-auth-server:8080
```

After editing `routes`, restart the proxy, using `docker compose restart mcp-proxy` on Docker Compose or `helm upgrade` on Helm.

The route is the first step in sending Anthropic's backend OAuth calls (`/token`, `/register` and discovery) through the tunnel, which helps when a source-IP allowlist on the authorization server blocks them. You then update the discovery metadata on both servers to use `https://auth.<tunnel-domain>`. MCP tunnels on Claude Platform are in research preview.